The `/product-legal:customize` skill in Anthropic's claude-for-legal repository gives three examples of downstream effects that Claude explains when editing a product counsel profile. Tightening a pattern's risk calibration from "fine" to "needs a real look" makes `/is-this-a-problem` and `/launch-review` start flagging it; existing reviews stay as written and must be re-run to apply the new posture. A new launch-review category adds a section to `/launch-review`, and `/is-this-a-problem` pattern-matches it in triage. A tighter marketing claims posture makes `/marketing-claims-review` flag more language as needing substantiation or reframing.